A shopping assistant that Rafael maintains keeps getting marked wrong on questions about product prices and software versions. When he checks by hand, its answers match what is true today.

The likely culprit appears under "Staleness" in the audit checklist of the eval-audit-and-sweep skill, part of Anthropic's "Picking the Right Model" workshop. Golden answers are the expected answers that a model's output is graded against. If tasks reference live facts, which the checklist lists as prices, dates, API responses, current events and library versions, Claude is told to check when the golden answers were last verified. Correct answers drift over time, and a model that gives the *currently* correct answer will be marked wrong against a stale key. Rafael should find out when his answer key was last confirmed before blaming the assistant.